Roughly 400 MB came off the peak memory of Claude Code's updater once auto-update binary downloads were written to disk as a stream rather than held in memory; that was version 2.1.205. About 7 MB came off the binary's size, and about 7 MB off startup memory, when a large bundled dependency stopped being inlined and was loaded lazily, which happened in Claude Code 2.1.203.